The Enterprise Frontier Safeguards (EFS, beta) application page in Anthropic's Verification Portal is the place to follow a pending review. It displays when a decision is expected, plus any items you must answer or retry. The decision itself is emailed by Anthropic, though on Claude Platform on AWS and Claude Models on Google Cloud (Anthropic managed) the email might not arrive. Companies that intend to accept the EFS terms should use the wait to prepare for the program requirements, since meeting them can take time.